The label "promptable offering" applies, under Anthropic's Enterprise Frontier Safeguards (EFS, in beta), to a product built on Claude that meets two conditions: people outside the company prompt the model, and they get open-ended responses. A company's EFS application in the Verification Portal, Anthropic's site for applying to programs, does not extend to such a product. Each of the company's customers then needs to apply for EFS or apply for Legacy zero data retention (Legacy ZDR). The one exception is a company that Anthropic lets check eligibility itself.